In the Compliance API, the `compliance_api_accessed` activity serves as the audit record for reads of Security posture results at `GET /v1/compliance/organizations/{organization_id}/security_posture`. A request made with a key for the parent organization, or with a key for a single organization on Claude Enterprise, records exactly one such activity if it clears the key check, the scope check, and the `anthropic-version` check and has no query parameter. The outcome of the request plays no part: a call that meets those conditions and then fails is recorded just as a successful call is.